The `id` field of the `UserRemoveResponse` object, in Anthropic's organization Users API, is a string holding the ID of the User, and it is deprecated. Anthropic's guidance is to use `user_id` instead. The two fields never differ, because `id` always has the same value as `user_id`.

```
UserRemoveResponse object
  user_id: string
  id: string   (Deprecated: use user_id)
```